**A friend at another company showed me Claude Design, but I can't find it anywhere in Claude. My company is on Enterprise. Is it hidden in my personal settings?**

It is an organization setting. On Team and Enterprise plans, an owner of the organization turns Claude Design on under Organization settings > Artifacts. If the feature isn't offered to you anywhere, ask an owner to enable it there.

Once it's on, you can begin in a few ways. Ask for a prototype, a mockup or a set of screens in any conversation on the web or in the desktop app, or open Artifacts in the sidebar and choose Design under Make something new.